**Installing the plugin-dev toolkit**

plugin-dev is Anthropic's toolkit of skills for developing Claude Code plugins. Its README gives two ways to get it running. The first is to install it from claude-code-marketplace:

```bash
/plugin install plugin-dev@claude-code-marketplace
```

The second, intended for development, is to use the plugin directly from its directory:

```bash
cc --plugin-dir /path/to/plugin-dev
```